Lucía, a contract designer with read-only access to a client's repository, sees engineers trigger actions by typing short instructions to Claude in pull request comments. She wants to ask for a fresh evaluation of a pull request the same way.

Those instructions are the comment commands of Claude Approvals, the GitHub check that reports who still has to approve a pull request. Two conditions apply to them: the command is posted as a new comment on the pull request, and the person posting it needs write access to the repository. Lucía lacks write access, so she asks an engineer who has it to post:

```
@claude approvals rerun
```

The engineer then watches the reactions on that comment. A 😕 reaction means that the command wasn't carried out in full. This particular command can run classifiers again, and those runs are billed.